The `/cold-start-interview` skill in Anthropic's claude-for-legal litigation-legal plugin asks solo lawyers for seed documents, meaning examples of their own work that Claude can read, when it covers house style. It requests three: a recent client update letter or email, an exemplar retainer or engagement agreement (a redacted copy is fine), and a hold notice if one was issued. When no client-update exemplar or retainer was uploaded, Claude offers to write the house-style rules up as a standalone memo the lawyer can reuse.